**Q: Besides the slash commands, I heard the Sales plugin for Claude has skills that kick in on their own. True? Which ones?**

True. The Sales plugin's skills activate automatically when they are relevant, unlike commands such as `/forecast`, which you type. The Claude marketplace listing names five:

- Account research supplies company intel and key contacts.
- Call prep offers suggested agendas and discovery questions.
- Daily briefings include pipeline alerts.
- Outreach drafting is research-first.
- Competitive intelligence provides differentiation matrices and sales talk tracks.

Relevance to what you are working on is the trigger, so a skill like call prep applies without being invoked by name.